Limits on what agents can read apply to web tools on a self-hosted Claude Managed Agents server. An agent that goes past them is refused with a `400` error when you save it or start a session with it. You can recognize this cause by the message, which names either a domain that isn't allowed or a maximum content size. Edit the agent so that it stays inside those limits.